**Hardening lines in `claude-runner.service`**

`claude-runner.service`, the example systemd unit for a Claude Code self-hosted runner on Debian or Ubuntu (x86-64) with the self-hosted Agent Proxy (public beta), ends with these hardening and shutdown settings. `CapabilityBoundingSet=` is left empty. `TimeoutStopSec=90` is the example's value, so size it according to your runner's shutdown timing.

```ini
NoNewPrivileges=yes
CapabilityBoundingSet=
RestrictAddressFamilies=AF_UNIX AF_INET AF_INET6 AF_NETLINK
SystemCallFilter=~@keyring io_uring_setup io_uring_enter io_uring_register
SystemCallErrorNumber=EPERM
SystemCallArchitectures=native
TemporaryFileSystem=/run:ro
PrivateTmp=yes
KillMode=mixed
TimeoutStopSec=90
```